`terraform import` is supported for the `anthropic_beta_bedrock_memory_store` resource of the Anthropic Terraform provider. It imports an existing Amazon Bedrock memory store, a named container for agent memories, into Terraform. The command takes the resource address, made of the resource type and a label, followed by the memory store's ID in quotes. This example uses the label `example_beta_bedrock_memory_store`:

```shell
terraform import anthropic_beta_bedrock_memory_store.example_beta_bedrock_memory_store '<memory_store_id>'
```